A freelance translator keeps all her project notes in the NotePlan app on her Mac and has started using Claude for drafting. She wonders whether anything exists that would link the two, so that her notes app is reachable from Claude.

The Claude marketplace lists a plugin named Noteplan at claude.com/marketplace/plugins/noteplan. Its description reads "MCP server for interacting with the NotePlan app on macOS". An MCP server, in this listing, is a piece of software that provides a set of named tools, and Noteplan's tools work on the NotePlan app. The description matches her setup on both counts: the app is NotePlan and the operating system is macOS, the only platform that the description names. To get it, she opens the Noteplan page in the marketplace and uses the "Add to Claude" link, which opens in a new tab.